**Uploading, inspecting, fetching and removing files with the Rust beta client**

A file's content arrives as a `ByteStream` from `GET /v1/files/{file_id}/content`, which the Anthropic Rust SDK exposes as `download(FileDownloadParams)`. Its metadata, a `BetaFileMetadata`, comes from `GET /v1/files/{file_id}` through `retrieve_metadata(FileRetrieveMetadataParams)`, and the same type is returned after `POST /v1/files` through `upload(FileUploadParams)`. A `Page<BetaFileMetadata>` results from `GET /v1/files` via `list(FileListParams)`, and `DELETE /v1/files/{file_id}` via `delete(FileDeleteParams)` yields `BetaDeletedFile`. These five beta methods are grouped under `client.beta().files()`.

```rust
// file is a FileDownloadParams
client.beta().files().download(file).await
// returns ByteStream
```